**Q: I usually give each bar its own bright color so the chart looks lively. That's in line with the design guidance in Anthropic's Data Analyst plugin, isn't it?**

It isn't. The plugin's data-visualization skill, in the anthropics/knowledge-work-plugins repository, tells you to use color purposefully: "Color should encode data, not decorate". Colors added only for liveliness are decoration. A second principle, "Highlight the story", says to use a bright accent color for the key insight and to grey everything else. If your bar chart compares ten regions and the finding concerns one of them, that region's bar gets the accent color and the other nine are grey.